**Three approaches the prompt never listed**

Asked for a description of an eco-friendly water bottle, the orchestrator in the Claude Cookbook orchestrator-workers recipe (configured for `claude-sonnet-5-5`) planned `technical-specifications`, `lifestyle-emotional` and `benefit-practical` versions. None of these labels appears in its prompt, which shows only two sample types:

```xml
<type>formal</type>
<type>conversational</type>
```

The run shows that subtasks are decided at runtime from the input. The `formal` and `conversational` entries in `ORCHESTRATOR_PROMPT` serve as a pattern for the reply's structure rather than as required work items.